**`status` on `platform_app_attest_authentication`**

The `status` object is an optional part of the `platform_app_attest_authentication` activity in the Claude Compliance API feed, `GET /v1/compliance/activities`. That activity records an attested mobile device's attempt to exchange an Apple App Attest assertion for Anthropic API credentials, and `status` reports the result of the token exchange. Its `outcome` string says whether the exchange succeeded or was denied. Its optional `reason` string is a short reason code for an exchange that did not succeed.